**My RBAC group delete call to the Claude API failed. Where in the response should my code look to find out why?**

Read `error.details.error_code` in the response body. The codes specific to the Delete RBAC Group endpoint (`DELETE /v1/organizations/rbac_groups/{rbac_group_id}`, beta, Claude Enterprise organizations only) appear as the value of that field. Three are listed:

- `rbac_group_grants_owner_access` (HTTP status 400)
- `rbac_group_owner_access_unconfirmed` (HTTP status 400)
- `sandbox_egress_restricted` (HTTP status 403)

Your handler shouldn't assume that every failure is one of these three. The endpoint can also return the general HTTP errors that any Claude API method can return, so include a fallback branch for those.